**Replace hand-written argument parsing with a JSON parser**

A regular expression that pulls values out of raw argument text depends on how characters are escaped, and Claude Sonnet 5.6 may escape them differently from Claude Haiku 4.5, Claude Sonnet 4.5 or Claude Sonnet 4. A standard JSON parser avoids that dependency, as in this Python example where `raw_arguments` holds the JSON text:

```python
import json

args = json.loads(raw_arguments)
```

Developers leaving Claude Sonnet 4 should also review equality checks, because a newline at the end of a string is now preserved in tool input.